**Telling TLS from plain HTTP in a Sandbox Runtime decider**

A decider that wants to know whether a request arrived over TLS or plain HTTP finds no scheme field in what Anthropic Sandbox Runtime's proxy sends it. The server name is an unreliable signal on its own: a TLS client that connects by IP address, for example, may send none, and its request then looks the same as a plain-HTTP one in that respect. Only `port` distinguishes the two cases. The server name, when a client in a terminated tunnel did supply one, is carried in the `sni` field of the `srt-proxy` `req` frame.